**Q: I've built a small web tool. If I turn it into an MCP App for Claude, should I just shrink the whole thing down and embed it next to the chat?**

That approach misses what MCP Apps are for. An MCP App is an interactive interface that appears within Claude's conversational flow, and Anthropic's design guidance asks developers to treat it as an extension of the conversation rather than a separate application that happens to show up alongside it. The goal is to help the user accomplish a meaningful task without breaking their flow. So start from what the person is doing in the chat with Claude, then design the interface as a continuation of that exchange instead of a miniature copy of your existing product.